A week has passed since a game studio restored its self-hosted Claude Managed Agents database, and it wants the disk space back. The leftover `_upgraded` database holds what clients wrote between the backup and the restore. The team has agreed that none of it is needed, which matters because deletion is permanent.

How to remove it depends on the deployment type. On Kubernetes, connect to the `postgres` database as a database administrator and run this statement, with your database name in place of `<database>`:

```sql
DROP DATABASE <database>_upgraded;
```

On Docker Compose, go to the old Compose directory and run:

```bash
docker compose exec -T postgres sh -c 'psql -U "$POSTGRES_USER" -d postgres -c "DROP DATABASE ${POSTGRES_DB}_upgraded"'
```

Both forms connect to `postgres` and target only the database with the `_upgraded` suffix.